**Q: We live in Webex meetings all day. If I connect Webex to Claude, what can I actually ask it to do with them?**

The Webex Suite MCP, listed in the Claude marketplace as Webex for Claude, covers both looking up meetings and changing them. You can ask Claude to show your upcoming and past meetings, check who attended and what their status was, get meeting summaries, and open recordings and transcripts. You can also ask it to create a meeting or update an existing one. The listing illustrates scheduling with "Schedule a 30-min call with my team on Friday at 2pm." and transcript access with "Show me the transcripts from yesterday's product review."